**Half my post ideas aren't ready when I think of them. Is there somewhere Claude can park them in Buffer, and some way to keep everything from becoming a mess?**

There is a place for both needs. Buffer, the social media planning tool with a plugin in the Claude Marketplace, has an Ideas board. You can ask Claude to save ideas to that board and then turn them into posts when you're ready. For organization, Buffer's listing points to reusable templates and tags, which Claude can use to keep your content in order. A rough thought can go onto the Ideas board today and become a post whenever you ask Claude to write it up.